The `journal-entry-prep` skill in Anthropic's finance plugin names four inputs for calculating accounts payable accruals, which record goods or services received but not yet invoiced at period end:

- Open purchase orders with confirmed receipts
- Contracts with services rendered but unbilled
- Recurring vendor arrangements, such as utilities, subscriptions and professional services
- Employee expense reports submitted but not yet processed